The RTMS connection architecture guide in the partner-built Zoom plugin (anthropics/knowledge-work-plugins) recommends region-matched routing for production. Its advice is to route Zoom RTMS connections to workers in the same region as the Zoom server, for lower latency. The region is identified by the code inside the server URL; `wss://rtms-sjc1.zoom.us/...` contains `sjc`, which means San Jose, California.